**Who fixes a Claude Code hook that a mod bypassed**

A Claude Code mod that runs first can pass an event on beyond a hook, and the hook is then skipped. Check `prependPlugins` in your user settings to decide who acts. A mod that you put in that setting is yours to change. Any other case goes to your administrator. Claude Code names the mod in quotes in the message `hook was skipped. "<mod>" runs first and sent the event on past it.`